**Glossary: terms for reading dropped thinking on the Claude API**

*Prefix check.* On models with preserved thinking, such as `claude-opus-5-6` and `claude-sonnet-5-6`, a thinking block fails this check when something before it changed after Claude produced it, or when a thinking block between others was left out or moved.

*`input_transformations`.* This response array lists the thinking blocks that the API dropped, and the invalid ones that it let through. When neither happened, the array is empty. It requires the beta header `thinking-binding-controls-2026-08-01` and a model that supports thinking. It sits next to `usage`. A stream delivers it in the `message` of the `message_start` event, but after a mid-stream fallback the copy in the final `message_delta` event is the one that counts.

*`path`.* This field gives the block's place in the request as you sent it, such as `messages.1.content.0`. The position in the 400 error can differ from your own index. For the first `prefix_binding_mismatch` entry, compare `system`, `tools`, and `messages` up to `path` with the conversation as it stood when the block was produced. Begin with `system` and `tools` if every block is listed.

*`thinking_dropped` with `prefix_binding_mismatch`.* The content before the block isn't what the block recorded. The fix belongs in your code.

*`thinking_mismatch_allowed` with `prefix_binding_mismatch`.* The failure and the owner are the same, but Claude read the block unchanged and it was billed. This entry appears only on some models, and only when `thinking.block_binding.prefix_mismatch_behavior` is unset.

*`thinking_dropped` with `model_binding_mismatch`.* The current model can't read blocks from the model that produced this one. Nothing needs fixing, and you keep sending the whole conversation.

*`thinking_dropped` with `organization_binding_mismatch`.* Another account produced the block, so the API dropped it. This is not a bug in your code.

*Any other `type` or `reason`.* Ignore the entry.